**Q: I assumed "Send to" in Claude Desktop on 3P was a direct upload from the desktop app to Gamma, with the model not involved. Is that right?**

No, Claude performs the transfer. In Claude Desktop on third-party (3P) 20.10192.0 or later, once the user picks an app and confirms, Claude Desktop hands Claude the design as a file, either in the chat or task beside the design or in a new task. Claude reads that file and uses the connector's tools to build a copy in the other app.

So the design's content travels to two places: your organization's inference provider and, by way of the connector, the destination app. The tool permissions that your organization has set for that connector govern every call Claude makes along the way.